**Our release job hit 404, 409, and 413 on the plugin endpoints in one week. What is each one telling me?**

In the Plugins API for Claude Enterprise organizations, they mean the following:

- **404:** The resource wasn't found. The same status is returned when the API is not enabled for your organization, so the endpoints read as nonexistent. A correct path can still produce it.
- **409:** A name is already taken, a version's `content_scan` field reads `processing` (its scan hasn't finished), or a conflicting upload is in progress.
- **413:** The request body is over the size limit. That limit is 200 MB for an upload and 32 MB for marketplace validation, so a body that fits an upload can be too large to validate.